**Debugging a resent conversation: were the async results rewritten?**

If an async-tool conversation on the Claude Messages API was resent in a new message thread (beta, `message-threads-2026-08-12`) and you are tracing what Claude received, the tool results need no reconstruction. Both kinds used with async tools, running results and late results, appear in the resent conversation in the form your code gave them. This pass-through is how a replay performed by the SDK's thread helper works.